**Can I stop a Claude Agent SDK agent from writing scripts all over my project?**

I want the agent to keep its write tools, but I need a say over where code files land. Is removing the tools my only choice?

**Answer:** No, use hooks. In the Claude Agent SDK, hooks let your code intercept the agent's tool calls before they execute, so you can control or modify them. The TypeScript Hello World example solves nearly your exact problem. It registers a `PreToolUse` hook, matched to the `Write`, `Edit` and `MultiEdit` tools, which enforces that `.js` and `.ts` files can be written only to the `custom_scripts` directory. You can write your own validation logic in the same kind of hook and point it at the folder you prefer.